**Q: My agent called `ReportFindings` and I'm parsing the result in TypeScript. What's at the top level of that output?**

In the TypeScript Agent SDK (`@anthropic-ai/claude-agent-sdk`), the `ReportFindings` tool's output type is `ReportFindingsOutput`, and it has three top-level fields. `count` is the number of findings reported. `level` is optional and repeats whatever value Claude passed in the call, which is one of `"low"`, `"medium"`, `"high"`, `"xhigh"` or `"max"`. `findings` is the array of findings, echoed back for the result body.

Check your version first, because `ReportFindings` requires Claude Code v2.1.196 or later. The Agent SDK version tracks its bundled Claude Code version by patch number, so you need SDK v0.3.196 or later. Since `level` can be missing, handle the undefined case in your code.